**After our code compacts a long Claude Fable 5.1 chat, the model forgets constraints the user set an hour ago. Our prompt just says "summarize this conversation." What's wrong?**

That one-line prompt leaves the model to guess what matters. Compaction means replacing a long history with a summary so the conversation can continue in a fresh context window. When your application does this itself, on the client side, the summarization prompt should name what the summary must retain. Claude Fable 5.1 responds well to that kind of explicit direction, so list the categories: decisions and constraints, approaches already tried, current status, open items, and exact details such as names and numbers. The Claude API's server-side compaction already gives the model this direction, so writing the instruction is a job only for client-side compaction.